**Q: Looking for the price list for Resumable Messages. Which numbers do I plug in for `claude-sonnet-5-5`, and do they carry over to our Microsoft Foundry deployment?**

Use the rates of the model. Model pricing lists the rates of each model, so for `claude-sonnet-5-5` on the Claude API that is where you look. For a cloud platform such as Microsoft Foundry, go to cloud platform pricing instead.

Keep in mind what those rates get applied to. Resumable Messages, which is in beta, continues a paused turn through additional requests, and the API bills each request of the turn that it serves, retries included. Your estimate should therefore cover every served request in the turn, and not only the first one.